**How to pick an Anthropic CLI version for managing agents as code**

The Anthropic CLI, run as `ant`, has a command named `ant apply` that manages resources as code. The version you need depends on which resources and settings your project uses.

1. **Start from 1.30.0.** That release (2026-09-03) introduced `ant apply` for five kinds of resource: agents, skills, environments, memory stores and deployments.

   ```bash
   ant apply
   ```

2. **Check for vaults.** Vaults were not in the original five. `ant apply` began managing them in 1.34.0 (2026-09-18).

3. **Check how deployments point at vaults.** A deployment has a `vault_ids` field. Version 1.41.0 (2026-10-14) made `ant apply` resolve file paths written in that field, so a project that uses paths there needs at least 1.41.0.

4. **List the Managed Agents features you depend on.** The CLI picked these up over several releases:
   - 1.32.0 (2026-09-10) added auto mode tool permissions for Managed Agents. It also added support for mounting a public GitHub repository in a session with no `authorization_token`.
   - 1.40.0 (2026-10-09) added workflows, multiagent configuration and thread status filtering.
   - 1.41.0 (2026-10-14) added `execution_identity` on agents.

5. **Take the highest number from the steps above.** A team that applies only agents and skills could begin at 1.30.0. Adding vaults raises the floor to 1.34.0, and multiagent configuration raises it to 1.40.0. Either `execution_identity` or file paths in `vault_ids` brings the requirement to 1.41.0.